Helen runs operations at a design agency that shares a Slack channel with a client company. Her staff use Claude in Slack in their own channels, but it did not answer in the shared one, so they copied questions back and forth.

A channel shared with another organization is a Slack Connect channel, and Claude Tag gained support for these in the Claude Code 2.1.300 release (October 14, 2026). The support is off by default. An Owner or a Claude Tag admin can let Claude in Slack answer in such channels, so Helen needs someone in one of those roles to enable it.

A related change helps when an internal channel later becomes shared. Access bundles an admin attached to that Slack channel keep applying once it becomes a Slack Connect channel, with no need to remove and re-attach them.